**Clicks landing in the wrong place after a zoom**

An executor that interprets Claude's click position relative to a zoomed image has picked the wrong frame. During computer use on the Claude API, positions keep referring to the pixel space of the full screenshot, before a `zoom` and after it. That is the coordinate rule of the computer toolset, `computer_toolset_20260801`. The rule comes with a condition on those full screenshots: they have to be within the model's image limits before you send them.